**Q: I was about to write string-replacement code in my MCP client to insert the user's values into a prompt. The client handles that substitution, doesn't it?**

It doesn't, so you can skip that code. With Model Context Protocol (MCP) prompts, the substitution happens on the server. The client sends the prompt name and an arguments dictionary through `get_prompt`, and the server generates the complete prompt with those values placed where they belong. The whole client side in Python is:

```python
async def get_prompt(self, prompt_name, args: dict[str, str]):
    result = await self.session().get_prompt(prompt_name, args)
    return result.messages
```

Nothing in this method edits the prompt text. It forwards `args` and returns the finished messages that the server built.